For the second time in one night, an astronomy club's observing assistant asks to write a new log under a filename that is already in use. The developer assumed that such requests would only ever carry fresh names. The Claude API's memory tool saves files under `/memories` through the application's handler, and its `create` command writes `file_text` to `path`:

```json
{
  "command": "create",
  "path": "/memories/log.txt",
  "file_text": "Targets:\n- Saturn\n- M13\n"
}
```

The recommended success reply is `"File created successfully at: {path}"`. Existing paths will come up, because the tool description says that `create` "creates or overwrites" a file. The handler has two valid options. It can return `"Error: File {path} already exists"`, which is the reference behavior, or it can overwrite the file with the new text.